Copying tool definitions by hand from a remote server into C# code has become a chore for the author of a code-review bot. The bot should let Claude use what `https://learn.microsoft.com/api/mcp` offers without that translation layer.

Tools from the MCP C# SDK, the `ModelContextProtocol` library, work directly with an `AnthropicClient` once the Anthropic C# SDK exposes it as an `IChatClient`, the chat interface from `Microsoft.Extensions.AI.Abstractions`. An `McpClient` connects to the endpoint, `ListToolsAsync` returns the server's tools, and those fill `ChatOptions.Tools`:

```csharp
using Anthropic;
using Microsoft.Extensions.AI;
using ModelContextProtocol.Client;

AnthropicClient client = new();

IChatClient chatClient = client.AsIChatClient("claude-opus-5-6")
    .AsBuilder()
    .UseFunctionInvocation()
    .Build();

McpClient learningServer = await McpClient.CreateAsync(
    new HttpClientTransport(new() { Endpoint = new("https://learn.microsoft.com/api/mcp") }));

ChatOptions options = new() { Tools = [.. await learningServer.ListToolsAsync()] };

Console.WriteLine(await chatClient.GetResponseAsync("Explain IAsyncEnumerable", options));
```

Passing `options` to `GetResponseAsync` is what makes the server's tools available to `claude-opus-5-6` for that request.